When someone asks to "prepare IC materials" or to "write IC memo", or mentions a "deal write-up", a "recommendation memo" or an "investment committee memo", they are using one of five listed triggers for a skill in Anthropic's anthropics/financial-services repository. IC stands for investment committee. The intended uses behind those phrases are getting ready for the committee, writing up a deal and producing a formal recommendation, and the skill that they trigger is named ic-memo.